A project tracker, chat, a knowledge base, design tools, analytics, and user feedback platforms can each be connected via MCP (Model Context Protocol) for use with a product management plugin in the Claude marketplace on claude.com. Connecting them is what gives the richest experience, according to the listing for that plugin, which is named Product Management.